CreateSession in Claude Managed Agents (beta) requires two fields in its request body: `agent` and `environment_id`. The second holds an environment ID such as `env_abc123`. For `agent`, a string ID is shorthand for the agent's latest version, and a `{type: "agent", id, version}` object names one specific version. Python and TypeScript call the operation with `client.beta.sessions.create`.

```json
{ "agent": "agent_abc123", "environment_id": "env_abc123" }
```